Claude's memory setting, which determines whether Claude remembers context from chats, can be turned on or off individually by members of Team and Enterprise plans, unless memory is turned off for their organization. Enterprise plans add one more condition: a member whose role is set to Custom also needs memory included in one of their custom roles.